Checking the credential and base URL is a step that comes before a billed latency test run from Claude Code. The check identifies which credential variable and which base URL the test will use, then compares both with what the Claude API application's own config or code specifies. It exists because the shell may hold Claude Code's own values instead of the application's. For an unattended session under `/claude-api latency-optimize`, the run does not happen when the code leaves it unsettled which credential and base URL the application uses.